**How Claude Desktop reaches the host of an SSH remote session**

When a user opens an SSH remote session, Claude Desktop has to connect to the host where that session lives. It has two ways to do this. It can hand the connection to the OpenSSH client on the user's device, or it can connect with a client of its own. That second option is the built-in SSH client. If the app mentions the "built-in library", it means this same client.